Whether an application calls Claude on Microsoft Foundry, on Claude Platform on AWS, on Amazon Bedrock or Amazon Bedrock (bedrock-runtime), or directly on the Claude API, the agentic tool-use loop can be left to the SDK. The same holds for Claude Models on Google Cloud in both forms, Anthropic managed and Google managed. The feature that makes this possible is the SDK tool runner, and on all seven platforms it is offered as beta.